# How to set up Binder Gauntlet in Claude Code

Binder Gauntlet is a skill in Anthropic's `anthropics/life-sciences` marketplace for Claude Code. It designs and checks de novo miniprotein binders, which are small proteins designed from scratch to bind a target. These steps prepare a machine for a first run on the public sample target.

**Before starting.** Two things must be in place. The first is GPU compute under your control. A single GPU machine is sufficient for the first run, and a Kubernetes namespace or a Slurm partition with GPUs comes in only when scaling out. The second is a person who can install open-source structure-prediction and design tools, either on the machine or in a container image. Claude Code has to run on a machine with a GPU, with the design tools already installed.

**Step 1. Install the skill.** Inside Claude Code, add the marketplace and then install the plugin:

```
/plugin marketplace add anthropics/life-sciences
/plugin install binder-gauntlet@life-sciences
```

**Step 2. Create the working folder.** In a terminal, clone the repository, make the folder, fetch the sample target and copy the template for the tools file:

```bash
git clone https://github.com/anthropics/life-sciences ~/life-sciences
mkdir ~/binder-run && cd ~/binder-run
sh ~/life-sciences/binder-gauntlet/sample/fetch-sample.sh
cp ~/life-sciences/binder-gauntlet/TOOLS.md.example TOOLS.md
```

**Step 3. Fill in `TOOLS.md`.** The copy made in step 2 is where you tell Claude how to call each tool on your machine. No other file in a Binder Gauntlet run is written by the user.

With these steps done, the folder `~/binder-run` holds the filled-in tools file and is ready for a Claude Code session.